**`read_only`, `action`, `match`, and `methods` across Claude Tag SDKs**

These four fields of a Claude Tag domain entry take other names in some SDK languages:

| API field | SDK name |
| --- | --- |
| `read_only` | `readOnly` (Java, PHP), `ReadOnly` (C#, Go) |
| `action` | `Action` (C#, Go) |
| `match` | `Match` (C#, Go), `request_match` (Rust) |
| `methods` | `http_methods` (Ruby), `Methods` (C#, Go) |

A domain entry is an allow or block rule in a Bundle, managed through the beta Claude Tag API that only Claude Enterprise organizations can use.